**Q: A colleague told me Claude for Financial Advisors will send client emails and update the CRM on its own once it's set up. Is that how it works?**

A: That isn't how Anthropic designed it. Claude for Financial Advisors is built so that the advisor stays in control, with approval required on critical tasks. Claude prepares briefs, summaries and draft analyses for the advisor to review. Administrative actions, such as CRM updates or draft client communications, are staged for the advisor's review and approval. Investment recommendations, client communications, compliance determinations and other regulated activities remain subject to human review and approval.